Seventy-five separate assets to manage in place of one piece of equipment is how the shift to renewable energy was summed up by an executive at AES. His comparison set a traditional power plant, which might have a single large turbine generating a gigawatt, against wind turbines that generate only 1.5 megawatts each. The comparison and its numbers belong to Dr. Sean Otto, AES's Senior Director of Data Science and Analytics, who is quoted in Anthropic's case study on how AES uses Claude.